**My understanding is that Rocket Money intends to keep Rowan limited to finances and isn't planning to turn it into a general assistant. Is that right, and why?**

That is right, according to Aaron Dignan, Rocket Money's VP of Product & AI. Rowan is the company's financial agent, built on Claude and reached by text message. In Anthropic's Rocket Money case study, Dignan tied its narrow scope to quality: "Specialization is what delivers a high quality experience, so Rowan will continue to think about one thing: money." The reasoning follows from Rocket Money's hypothesis that people will eventually hire a handful of specialized agents for the major roles in their life. Rowan's design reflects the same scope, since fall-throughs in the classifier that routes incoming requests catch off-topic ones early so a conversation doesn't drift away from money.